Fast mode belongs to the paid group of Claude API latency levers, the changes that may shorten a wait but cost money. Before fast mode is measured or adopted, two numbers go side by side: what a task in the application costs today, and what fast mode would add to it. The added amount comes from fast mode's current live documentation page. When a cost limit is already in place, the only thing left to state is whether fast mode fits under that limit, along with its price.